Visual tokens measure an image against the Claude API's total size limit for high-resolution-tier models, meaning Claude Opus 4.7 and later. The count is `⌈width / 28⌉ × ⌈height / 28⌉`, with each quotient rounded up, and the maximum is 4,784. A 1280x720 computer use screenshot works out to 46 × 26 = 1,196. For these models, an application should size screenshots to the visual-token limit in place of a total pixel count, while also respecting the 2,576-pixel long edge.